**How can I tell if a machine's Claude Desktop is actually in third-party mode?**

Generate a diagnostic report on that device. In Claude Desktop, go to Help > Troubleshooting > Generate Diagnostic Report, then look inside the exported file for `deployment-mode.txt`. It shows whether the app is in third-party mode.

That mode is Claude Desktop on 3P, where model inference goes through a provider you configure: Amazon Bedrock, Google Cloud's Agent Platform (formerly Vertex AI), Microsoft Foundry, or your own LLM gateway. If you're migrating from Claude Enterprise, run this check on a device as part of the pilot phase.